A teacher who uses an AI tool other than Claude.ai can still do the hands-on practice, because any AI tool works. Having access to one is recommended, and Claude.ai is simply the tool that appears in the examples. This is the setup advice for learners in AI Fluency for pK-12 Train the Trainer on Claude Academy.